**Where Claude users share solutions and help one another**

Sharing solutions, helping each other, and pushing the boundaries of what is possible with AI are the three activities that Anthropic gives as reasons to take part in its community of people who work with Claude. Anthropic sums up the idea in the phrase "where problem solvers think together." The group that this phrase describes is called the Claude Community.